**The link-or-create decision**

Enterprise Frontier Safeguards (EFS, beta) setup on Claude Platform works best with a list, prepared in advance, of organizations to link and organizations to create. Three rules shape that list. EFS is unavailable to any organization that isn't linked to the company in the Verification Portal. The company can't remove a link by itself afterward. And when it picks a new organization, the portal usually creates that organization as the terms are accepted.